Adaptation speed, a success criterion for LLM-based support ticket routing, measures how quickly Claude adapts to new categories or changing ticket patterns. The test has two steps: introduce new ticket types, then measure how long the model takes to reach satisfactory accuracy on them. More than 90 percent is one example of a satisfactory level. The target is adaptation within 50–100 sample tickets.